**My mod's links work in the terminal but show up as ordinary text in the Desktop app. What's going on?**

The Desktop app and the VS Code extension are stricter than the terminal about the `href` of a `Link`, the element a Claude Code mod uses to draw a link. In those two apps, a `Link` draws as plain text unless its `href` meets all three requirements:

* It's an `https:` URL, or an `http://localhost` URL such as `http://localhost:3000`.
* It has no `@`. Write an `@` in the path or query as `%40`.
* It's spelled the way `new URL(href).href` returns it, apart from a missing `/` after the host.

The terminal applies none of these rules, so a link that looks fine there can still fail in the other two apps.